**Who invoked a computer tool call**

A call to a computer action such as `right_click` or `screenshot` in the Claude beta Messages API can come from the model directly, or from a server tool acting on behalf of the model. The tool use block for the call has a place to record which of the two parties it was. That information sits in the field named `caller`, typed as `BetaToolUseCaller`. Because the field is optional, a computer toolset block may appear without it.